A coding bootcamp's developer is indexing transcripts so that instructors can search them. One transcript, from a marathon session on a user's laptop, refuses to come through, and his workaround is a timer that sends the identical call again every ten minutes.

The timer should go. In Claude Platform's Compliance API, a local session is one that runs on a user's machine, while a remote session runs in the cloud. For a very large session, the local session messages endpoint can reply with a 400 whose message says that a page of the transcript is too large to read. The marker to test is `error.details.error_code` equal to `transcript_page_read_limit_exceeded`.

This 400 differs from the usual kind, since it can appear even when all parameters are valid. The same request should not be resent, so the indexer should detect this code and stop repeating that call.